**`CLAUDE_CODE_SHELL_PREFIX`**

`CLAUDE_CODE_SHELL_PREFIX` is a command prefix that wraps the shell commands Claude Code spawns, which makes it useful for logging or auditing. It covers four kinds of command: Bash tool calls, hook commands, status line commands, and the startup commands of stdio MCP servers. Two kinds of hook are left unwrapped, since PowerShell hooks and exec-form hooks run without the prefix.

```bash
export CLAUDE_CODE_SHELL_PREFIX="/path/to/logger.sh"
claude
```